**`DefaultHttpxClient` helpers and the switch to `httpx2`**

The `DefaultHttpxClient` helpers stayed unchanged in v1.0 of the Anthropic Python SDK, released August 20, 2026, even though the HTTP layer moved from `httpx` to `httpx2`, a maintained, API-compatible fork. Other HTTP customization did need edits. Custom `http_client`, `Timeout`, and transport objects had to be built from `httpx2`. An application relying on tracing or mocking libraries that patch `httpx` had to make this call at startup:

```python
import httpx2

httpx2.alias_httpx()
```